`safeguards_storage`, `transcripts_storage` and `external_key_id` configure storage and the key in the Claude Platform Admin API request that creates an Enterprise Frontier Safeguards (EFS) workspace. Set the first two to your bucket, the same one in both. If they differ, Safety Cases and Transcripts (readable copies of prompts and responses) might not arrive. Set `external_key_id` only if you use a customer-managed key, and keep in mind that attaching the key is permanent.